A topic taught this term but never seen on the professor's earlier exams still merits some review, though not heavy weight. The reverse case, a topic that old exams tested but the current syllabus omits, is unlikely to return. Both observations come from comparing past exams against the class syllabus, and they are the "absent patterns" recorded by exam-forecast, a skill in the law-student plugin of Anthropic's claude-for-legal repository.